The Atlassian Forge Skills plugin in the Claude marketplace provides lookups into two references: the Forge docs and the Atlassian Design System. These lookups happen via MCP, and the plugin ships Forge MCP configuration together with its Forge-focused skills. The lookups are listed in addition to the plugin's app-building tasks, such as scaffolding, deployment and debugging.